A greeting-card shop's verse generator waits and tries again whenever the Claude API answers 429. One afternoon the account hits its monthly spend cap, and the Python code treats it as ordinary rate limiting. The dedicated spend-cap handler, placed lower in the `try` statement, never runs.

The Messages API returns the error code `enforced_spend_limit_reached`, which means the monthly spend cap was reached, with HTTP 429. `anthropic.RateLimitError` matches 429s in general, so it catches this code too when it comes first. The fix, on the latest SDK version, is to reorder:

```python
client = anthropic.Anthropic()

try:
    client.messages.create(
        model="claude-opus-5-6",
        max_tokens=1024,
        messages=[{"role": "user", "content": "Write a birthday verse."}],
    )
except anthropic.EnforcedSpendLimitReachedError as e:
    print("Monthly spend cap reached:", e.api_message)
except anthropic.RateLimitError as e:
    print("Rate limited. Request ID:", e.request_id)
```

A branch added later for any other error code also belongs above the broader branches.